**Q: What do I put in the Terraform provider block for Claude on Google Cloud? Is the project name enough?**

The project alone isn't enough. For Claude Models on Google Cloud (Anthropic managed), the Anthropic Terraform provider requires three arguments:

```hcl
provider "anthropic" {
  platform             = "google_cloud"
  google_cloud_project = "my-project-id"
  workspace_id         = "wrkspc_01AbCdEf23GhIj"
}
```

`platform` must be `"google_cloud"`, written with an underscore. `google_cloud_project` identifies your Google Cloud project, and `workspace_id` holds the ID of the workspace to use. Swap in your own project and workspace values. The block contains no credential: on this platform the provider authenticates with Application Default Credentials, and the account behind them needs an IAM role on the project.